A scope table lists the boundaries of an eval hill-climbing loop, in which a Claude-powered app is edited round by round and rescored on a fixed eval. It has exactly two columns, headed "will change" and "won't touch." The entries come from the earlier agreement with the user about what is in scope. The table is meant to be read at a glance, so that the user knows precisely which files and knobs are in play before approving the plan.